Objectives, methods, timeline and participants go into a research plan, while questions, probes and activities belong in an interview guide. Themes, insights and recommendations are written up in a synthesis report, and key quotes and observations are collected in a highlight reel. These are the four deliverables listed by user-research, the skill in Anthropic's Design plugin that helps plan, conduct and synthesize user research studies.